`AccountRef.name`, the general ledger account category on a QuickBooks transaction, is the field that the month-end-prep skill in Anthropic's small-business plugin checks for uncategorized items. The skill tells Claude to flag a transaction as uncategorized when the field is any of these:

- "Uncategorized Income"
- "Uncategorized Expense"
- "Uncategorized Asset"
- blank or null
- "Ask My Accountant"

The last value is QuickBooks' built-in "I don't know" category.